**Checklist for a homegrown desktop agent on the Claude API**

*I lead a QA team and need to split the work into tickets. If we host the desktop that Claude controls ourselves, which pieces do we have to deliver?*

Plan four tickets, one per component of a custom computer use environment:

1. **The environment:** a virtualized or containerized machine suitable for computer use with Claude.
2. **The action code:** your implementation of the computer use tool's actions, such as `screenshot`, `left_click` and `type`.
3. **The agent loop:** the process that talks to the Claude API and runs the `tool_use` results through your action code.
4. **The entry point:** an API or a UI where user input starts the loop.

Your application executes every call in an environment that you control, so all four pieces belong to your team.